**The `advanced-tool-use-2025-11-20` beta**

`advanced-tool-use-2025-11-20` is the value that the Claude Cookbook tutorial of November 24, 2025 adds to `betas` for Programmatic Tool Calling (PTC), the Claude API feature in which Claude writes code that calls tools in the code execution environment. According to that tutorial, PTC requests must use the beta messages API, which is `client.beta.messages.create` in the Anthropic Python SDK (version 0.72 or later is listed as a prerequisite). Here `request_params` is a dictionary holding `model`, `max_tokens`, `tools` and `messages`:

```python
response = client.beta.messages.create(
    **request_params,
    betas=["advanced-tool-use-2025-11-20"],
)
```